**When the organization settings in Claude combine plugins and skills**

An Owner on a Claude Team or Enterprise plan who is rolling out a member's skill or plugin may find the steps gathered as tabs named **Policy**, **Requests**, and **Inventory**, with access options reading **Installed by default** and **Required**. In that layout, the Owner works through those tabs in place of the separate **Policy**, **Requests**, and **Plugins** pages of **Organization settings**. It applies to organizations whose settings have one **Plugins & skills** page.